An appended `tool_removal` block or an appended system message carries a safety change into a Claude conversation that is already running. The first withdraws a tool, and the second delivers a changed instruction. Both are append-only: they add to the conversation and leave earlier content as sent, which is what the preserved-thinking prefix check requires for replayed `thinking` blocks. Ordinary `system` and `tools` updates go only to new conversations, but a tool removed or an instruction changed for safety reaches running ones too, through these forms.